# Worked example: answering a returning Dispatch user

Priya hasn't used Claude Cowork for a while. She writes to her teammate Tomas: "I was in the Dispatch beta. I'd send Claude a message from my phone and it would do the task on my computer. I'd like to pick that up again. Has everything from back then been transferred somewhere for me?"

Tomas breaks the message into parts before he replies.

**Is her memory of the feature right?** It is. Dispatch let a user message Claude from a phone and have Claude work on their computer, and it was available as a limited beta.

**Can she pick it up again?** Not with Dispatch, which has been retired.

**Were her chats transferred?** Not unless she chose to transfer them. Dispatch chats don't move without the user opting to move them.

**What about her Dispatch memory?** It follows the identical rule. A move happens only by her choice, so she shouldn't assume that one took place during her absence.

His reply reads:

> "You remember it correctly. Dispatch was the limited beta for phone-to-computer work with Claude, but it's retired now. Nothing gets moved automatically: your Dispatch memory and your Dispatch chats don't move unless you choose to move them. If you never did that, treat both as not moved yet."

Tomas mentions memory and chats separately because Priya asked about "everything," and she needs to know that the rule applies to both.